**Do raw API bodies expose prompts if the other logging switches are off?**

*I left prompt and tool logging off in the Claude Agent SDK, so I figure turning on `OTEL_LOG_RAW_API_BODIES` won't reveal prompts or tool output. Correct?*

No. `OTEL_LOG_RAW_API_BODIES` exports the Anthropic Messages API request and response JSON as OpenTelemetry log events, and those bodies can include the entire conversation history. Extended-thinking content is redacted from them. Enabling the variable implies consent to everything that `OTEL_LOG_USER_PROMPTS` (prompt text), `OTEL_LOG_TOOL_DETAILS` (tool input arguments and real names), and `OTEL_LOG_TOOL_CONTENT` (tool output) would reveal, even though you left those three unset. Turn it on only if your observability pipeline is approved to store the data your agent handles.